**Worked Example: What a Description Becomes in Instant Website by WeInc**

Suppose the owner of a small bakery uses Instant Website by WeInc, a plugin for Claude. She types "Put my business online", one of the starter prompts that WeInc lists alongside "Make me a website", "Website in seconds" and "Change my website". She then gives Claude the bakery's name, its town, the services it offers, its opening hours and a phone number, and asks for green. She mentions no prices, no customer reviews and no WhatsApp number.

**What appears on the site.** The name and town go into the heading and the page title. Her services and her opening hours are set out in their own sections. Green is used because she asked for it; without that request, the colours would have been ones suited to her kind of business, as the fonts are. The photos are of businesses like hers.

**How visitors reach her.** Like every site the plugin makes, hers has a contact form. Call and WhatsApp buttons depend on the numbers a user gives, and she has supplied a phone number. Messages that visitors send arrive by email and are kept in her WeInc account.

**What stays off the site.** According to WeInc's listing, the page shows only what the user told Claude, and nothing is made up to fill gaps. The listing names reviews, prices, phone numbers and opening hours as things that are not invented. On that basis the bakery's page carries no made-up prices or reviews. Prices that she does give Claude would have a section of their own.